`zoom_events_email:read` is a Zoom Events classic OAuth scope, an app permission described as "View emails for an event". Its variant `zoom_events_email:read:admin` carries the same description. The classic scopes reference in the partner-built Zoom plugin (`anthropics/knowledge-work-plugins`) associates both with two APIs: List event email types and List event emails sent status.